A retrieved page that contains screenshots or other media can't be passed whole as a Claude API search result, because only its text is accepted there. An empty string doesn't qualify either. Each entry has to look like `{"type": "text", "text": "Some passage"}`, with at least some text in it. These limits apply to the items of the `content` array in a `search_result` block.